To find out who attended a Webex meeting and their status, read its summary, or pull up its recording or transcript, a user can ask Claude directly. The same goes for looking at past and upcoming meetings, or for creating a meeting or updating one. A request might read "Show me the transcripts from yesterday's product review." These meeting features come from the Webex Suite MCP, which the Claude marketplace lists as Webex for Claude.